**Q: Can Anthropic's small-business plugin post a customer's email and phone number to our team channel so everyone has them?**

No. According to the plugin's shared personal-data file, `small-business/shared/personal-data.md` in the anthropics/knowledge-work-plugins repository, customer contact details go only where the skill's step sends them. The file names two destinations: the CRM of record, or the draft addressed to that customer. It rules out a shared channel post and any artifact meant for a wider audience. Unlike Social Security numbers, which the plugin never reproduces at all, customer contact details can appear in output, but only in the place the skill's step calls for.